A general counsel's company is opening an office in London, and he wants the team's regulatory monitoring to follow UK and EU bodies too. Nobody on staff knows where those bodies publish machine-readable updates.

The `reg-feed-watcher` skill in anthropics/claude-for-legal (regulatory-legal plugin) ships with a list for this purpose. Its directory contains `references/source-catalog.md`, a curated catalog of RSS, JSON and HTML sources. The catalog spans five categories: US federal, US state, EU/UK, international, and secondary/aggregator.

The skill tells Claude to use the catalog in two cases: when configuring new sources, and when the user's watchlist (the set of regulators being followed) has coverage gaps. Adding EU/UK feeds for the new office is the first case, so the EU/UK category of the catalog is where candidates come from.